**Decision guide: does the Control Plane plugin fit the job?**

Control Plane appears among the Claude marketplace plugins at claude.com/marketplace/plugins/controlplane, where its tagline reads "Deploy, scale, and debug cloud apps from one platform." These questions match common needs to the claims in its listing.

**Where must the app run?** The listing says that Control Plane treats AWS, GCP, Azure, Oracle Cloud, and hardware that the user owns as one platform for containerized apps.

**Will the app hold data or accounts?** An app that keeps records, files, or sign-ins gets a planning step. The plugin works out the database, storage, and sign-in with the user ahead of any coding.

**Do workloads need to reach a cloud provider?** For AWS, GCP, and Azure, they connect through the user's registered cloud accounts without stored keys. Oracle Cloud is named as a place to run apps, but it does not appear in that statement about access.

**Is spending the concern?** The plugin sets the CPU and memory that workloads use against the amounts reserved for them. That comparison identifies over-provisioned workloads, meaning those with more reserved than they use, which inflate a cloud bill.

**Are additional services or an export needed?** Services can be installed from the Template Catalog, and a user's setup can be exported to Terraform.